**A plugin summary reads like the text of one of its skills**

A catalog page built from the Claude Enterprise Plugins API might show a plugin summary that describes a single skill, runs past 500 characters, and matches nothing in the downloaded `.claude-plugin/plugin.json`. This is possible behavior. The 500-character cap applies to an uploaded manifest, while the API can return a skill's full description in place of the manifest's text, and that text can be longer. The field involved is the plugin's `description`.